A developer hoping to watch tool calls, tool results or MCP results build up incrementally on a Claude Managed Agents stream will not get that, because none of them is ever previewed. The same holds for anything happening on a thread other than the one the connection reads. To see a subagent's text as it is generated, open that subagent's own stream at `GET /v1/sessions/{sid}/threads/{tid}/stream` and opt in there with `event_deltas[]`. Live previews cover just the assistant text of the connection's own thread.